An answer needed mid-task is sometimes sitting in a calendar entry or a chat thread. According to Anthropic, Claude Fable 5 recognizes such cases and fetches the information unprompted, provided the tools are connected, because it judges well when a tool is worth using. Every added connection also means less pasting of material into the conversation. For these reasons Anthropic's setup advice for Claude Cowork is to link everyday tools first: email, calendar, documents or the team's chat.